**Inputs to the tres-asc845-swap-reprice-skill**

The tres-asc845-swap-reprice-skill, a Claude Code skill in the TRES Finance plugin, needs the user to name the target ERP account, meaning the clearing account to zero out. It also needs a transaction scope, given either as a date range (`timestamp_Gte` / `timestamp_Lte`) or as specific transaction hashes. The user must approve before any mutation is executed. In addition, the skill asks for optional activity tags, the currency (USD by default), and a choice between dry-run mode, which only previews, and execute mode.